**New to Zoom Virtual Agent here. How do I get it showing inside my iPhone app, and how does it receive its configuration?**

The `virtual-agent/ios` skill in the partner-built Zoom plugin (in Anthropic's knowledge-work-plugins repository) describes two steps for this. Your app loads the campaign URL in a `WKWebView`, the iOS web view that the integration is built on. For configuration, the app injects `window.zoomCampaignSdkConfig` into the page using `WKUserScript`, the mechanism the skill names for script injection.

So `WKWebView` displays the campaign, and `WKUserScript` supplies `window.zoomCampaignSdkConfig`. Order matters: one of the skill's hard guardrails is that scripts and handlers are registered before web interaction. Zoom's official documentation for this integration is at https://developers.zoom.us/docs/virtual-agent/ios/.